**Worked example: the life of one message batch's data**

Suppose a developer submits article summary requests on March 1 through the Message Batches API, the Claude Platform feature for asynchronous bulk processing of Messages requests. Following the data day by day shows what is stored and for how long.

**March 1, creation.** The batch is created and its `created_at` time is set. The retention clock begins here. Request data and response data are both kept for up to 29 days from this moment, which points to March 30.

**March 1, processing.** The requests sit on the server while they are worked through, and finished responses accumulate there too. Asynchronous processing needs both inputs and outputs stored until the batch completes and the results have been retrieved.

**Branch A: an error in the prompt is spotted mid-run.** The developer wants to discard the batch. It is still in progress, so cancellation comes first. The call to `DELETE /v1/messages/batches/{batch_id}` follows the cancellation, which might not take effect right away.

**Branch B: the batch ends on March 2.** The `ended_at` time does not reset the clock, and the limit remains March 30. The developer downloads the results on March 3 and may delete the batch that day with the same `DELETE` endpoint, or on any later day in the window.

In both branches, the data handling status of `/v1/messages/batches` is the same: the endpoint is not eligible for zero data retention, and it is not HIPAA eligible.